**Q: My usual trick for getting JSON is forcing a tool call with `tool_choice`. Claude Fable 5.2 rejects it. What's the replacement?**

Forced tool use isn't supported on Claude Fable 5.2. In the Messages API, both `{"type": "any"}` and `{"type": "tool", "name": "..."}` as `tool_choice` produce a 400 `invalid_request_error`. Keep the automatic setting:

```json
{
  "tool_choice": {"type": "auto"}
}
```

For schema-valid JSON, combine that with `strict: true`, which is strict tool use, or use JSON outputs. Both belong to structured outputs, and neither is available for Claude Fable 5.2 in an organization with customer-managed encryption keys. In that case, omit `strict` and validate the tool input in your code.